**`execute` parameter types in the TypeScript computer toolset**

`execute` can be overridden on `BetaAbstractComputerToolset20260801`, the beta computer use class in the Claude TypeScript SDK. In the override, the `name` parameter has the type `BetaComputerMemberName` and the `input` parameter has the type `BetaComputerMemberInput`. An override also counts as implementing `type`, `key`, and `hold_key`, so the constructor needs `confirm` or those tools turned off. Import both types from one module:

```typescript
import type {
  BetaComputerMemberInput,
  BetaComputerMemberName
} from "@anthropic-ai/sdk/resources/beta";
```